**Claude Sonnet 5.6 model ID on Amazon Bedrock and other platforms**

*The model ID is identical everywhere, right? I plan to reuse `claude-sonnet-5-6` on Bedrock.*

Amazon Bedrock is the exception. On Amazon Bedrock (bedrock-runtime), Claude Sonnet 5.6 has this ID:

```text
global.anthropic.claude-sonnet-5-6
```

Every other platform that offers Claude Sonnet 5.6 uses the plain form:

```text
claude-sonnet-5-6
```

That covers the Claude API, Microsoft Foundry, Claude Platform on AWS, and Claude Models on Google Cloud in both its Google managed and Anthropic managed versions. Watch the two AWS options in particular. Claude Platform on AWS takes `claude-sonnet-5-6`, while Amazon Bedrock (bedrock-runtime) takes the ID with the `global.anthropic.` prefix.